**Lab exercise: from an empty repository to an authenticated eligibility check**

Goal: set up the code that checks whether your end customers (the customers of your Claude-based product) meet Anthropic's criteria for zero data retention (ZDR). This exercise uses one available method, matching against Anthropic's eligibility list on your own systems.

**Step 1: gather the input.** Export your end customers with each company's legal name and primary domain. Keep the names out of any Claude Code conversation.

**Step 2: let Claude Code draft the code.** Run `claude update`, move to the repository that builds your requests, and enter:

```text
/claude-api customer-zdr-eligibility
```

The prompt fails when telemetry is off, and when Claude Code runs through a cloud platform or a Claude apps gateway. Never paste end-customer names or the eligibility list into Claude Code.

**Step 3: pick a credential.** While you work on your own machine, use CLI sign-in. Once the check runs as a workload, give it a Workload Identity Federation token with the `workspace:developer` scope. In both cases the credential needs the developer role or higher.

**Step 4: test access.** After your company has accepted the Platform Zero Data Retention terms, this Python SDK call finds the newest version of the list. It works only on the Claude API and needs the `platform-efs-attestation-2026-11-05` beta, which the SDK sends for you.

```python
import anthropic

client = anthropic.Anthropic()

page = client.beta.user_profiles.eligibility_lists.list(
    policy="efs_edc_20261119",
    limit=1,
)

for version in page.data:
    print(version.id, version.file.size_bytes, version.file.sha256)
```

**Check yourself.** Which credential would a scheduled job use, and with what scope? It would use a Workload Identity Federation token scoped to `workspace:developer`.